High-volume document work, such as extracting key information from many legal documents or converting a collection of PDFs into structured formats, needs a way to hand Claude many files at once. On Claude Platform the PDF requests can be gathered into a list and submitted in a single call, with each entry holding its own document and prompt. Answers arrive after asynchronous processing, so the application collects them later. The feature that provides this is the Message Batches API.